An app that uses one model for direct Messages API calls and for Managed Agents sessions on the Claude API may need to handle declined requests in both places. The overlap between the two lists for classifier refusals (responses ended by a safety check) has nine models. Three are Fable models (Claude Fable 5, 5.1 and 5.2), three are Opus models (Claude Opus 5, 5.5 and 5.6), two are Sonnet models (Claude Sonnet 5.5 and 5.6), and one is Claude Haiku 5.5. Managed Agents support is Beta, and Messages API support is Available.